**Code section of the Compliance API**

The Code section of Anthropic's Compliance API groups four endpoints under the path `/v1/compliance/apps/code/artifacts`. They are named List Code Artifacts, Download Code Artifact Version Content, Download Code Artifact Content, and Delete Code Artifact. The first three use the GET method, and the last uses DELETE.

```
GET    /v1/compliance/apps/code/artifacts
GET    /v1/compliance/apps/code/artifacts/{artifact_id}/versions/{version_id}
GET    /v1/compliance/apps/code/artifacts/{artifact_id}/content
DELETE /v1/compliance/apps/code/artifacts/{artifact_id}
```